Sales reps at a software reseller complain that their scheduling assistant in Zoom books calls silently, leaving them to hunt for the link. Their developer wants a tidy confirmation posted back in the chat.

The Zoom plugin's sample Team Chat bot, in Anthropic's knowledge-work-plugins repository, confirms a new meeting with a chatbot message built from a `head` and a `body` array. The `head` is `{ text: 'Meeting Created' }`. The `body` holds a `message` element, a `fields` element whose key/value items show start time, duration and the meeting's `join_url`, and an `actions` element with buttons.

```javascript
await sendChatbotMessage(toJid, accountId, {
  head: { text: 'Meeting Created' },
  body: [
    { type: 'message', text: `Meeting "${topic}" created successfully!` },
    {
      type: 'fields',
      items: [
        { key: 'Start Time', value: start_time },
        { key: 'Duration', value: `${duration} minutes` },
        { key: 'Join URL', value: meetingData.join_url }
      ]
    },
    {
      type: 'actions',
      items: [
        { text: 'Join Meeting', value: `join_${meetingData.id}`, style: 'Primary' },
        { text: 'Share Link', value: `share_${meetingData.id}`, style: 'Default' }
      ]
    }
  ]
});
```

Here `meetingData` is the parsed JSON response from the meeting-creation call.